Starting a build-failure explainer for a self-hosted Claude Managed Agents server, a developer needs a reading loop and considers the first example in the hosted Session event stream guide. That example closes the stream at any pause, which makes it the wrong base. On a self-hosted server, a session pauses if no worker takes a `bash` call for about 3 minutes, and the turn resumes when a worker runs it.

The better loop keeps reading when a `session.status_idle` event has `stop_reason.type` equal to `requires_action`, meaning paused for a tool call. In the Python SDK:

```python
import os

from anthropic import Anthropic

client = Anthropic()
session_id = os.environ["SESSION_ID"]

with client.beta.sessions.events.stream(session_id) as stream:
    client.beta.sessions.events.send(
        session_id,
        events=[
            {
                "type": "user.message",
                "content": [{"type": "text", "text": "Explain why the build failed."}],
            },
        ],
    )

    for event in stream:
        match event.type:
            case "agent.message":
                for block in event.content:
                    if block.type == "text":
                        print(block.text, end="")
            case "session.error":
                error_message = event.error.message if event.error else "unknown"
                print(f"\n[Error: {error_message}]")
            case "session.status_idle":
                if event.stop_reason.type != "requires_action":
                    break
            case "session.status_terminated":
                break
```

Custom tool calls and confirmation requests still need an answer from your code. This loop doesn't reconnect, and the server can close a stream after 10 minutes without events.